**Benchmarking Opus 4.8 against Claude Opus 5 with one request body: is that fair?**

*I send identical TypeScript `client.messages.create` arguments to both models and change only `model`. Neither request has a `thinking` field.*

The two runs aren't configured alike, even though the arguments match. On Opus 4.8, and on Opus 4.7 too, omitting `thinking` means the model answers without extended thinking. Claude Opus 5 reads the same omission as adaptive thinking, exactly as if you had sent `thinking: { type: "adaptive" }`. Your benchmark is comparing a model that isn't thinking with one that is.

To line them up, send the setting explicitly to both, since Opus 4.8 also uses adaptive thinking when asked:

```typescript
thinking: { type: "adaptive" },
```

Any Claude API code that migrates from Opus 4.8 or 4.7 to Opus 5 meets this same change.